Enabling the unified HIPAA configuration does not always involve accepting a Business Associate Agreement at that step; when Anthropic enables it for an organization, for instance, none is accepted. In those cases the Compliance API activity `org_hipaa_full_configuration_enabled`, read from `GET /v1/compliance/activities`, leaves out its agreement details. When an administrator did accept one, the activity names it in two ways: a version label like "2026-05-06" in `baa_version_label`, and a hex-encoded SHA-256 digest in `baa_content_hash`.